**The `session_id` field on Agent SDK messages**

`session_id` is a field on the messages that the TypeScript Agent SDK returns, and it holds the ID of the session. Any received message will do, so code typically assigns it inside the `for await` loop that reads the response:

```typescript
import { query } from "@anthropic-ai/claude-agent-sdk";

const initialQuery = query({
  prompt: "Remember this number: 42",
  options: { model: "claude-opus-4-7" }
});

let sessionId: string | undefined;
for await (const msg of initialQuery) {
  sessionId = msg.session_id;
}
```

The same assignment works over `session.stream()` in the V2 session API, which is present on Agent SDK 0.2.x and was removed in 0.3.142.